# Questions and answers: using `/btw` around subagents in Claude Code

`/btw` is Claude Code's command for a side question, one that is answered without tools and isn't added to the conversation history. A subagent, by contrast, has tools and begins from the prompt it is given.

**Claude is in the middle of a long response. Will `/btw` disturb it?**
No. The side question runs on its own and leaves the main turn uninterrupted. It sees the conversation so far, minus the reply still being written.

**How do I ask what a subagent did?**
Open the subagent's transcript and run `/btw` there. On Claude Code v2.1.314 or later, Claude uses that transcript in place of the main conversation:

```
/btw which files did this subagent read?
```

**Will that question know about side questions I asked elsewhere?**
A later `/btw` from that transcript sees only the side questions that were asked from that same transcript.

**Does a teammate in an agent team behave like a subagent here?**
It does not. With a teammate's transcript open, the answer still comes from the main conversation.

**When is `/btw` the wrong tool?**
Whenever the answer isn't in the session yet. `/btw` has a view of the full conversation, or of the open subagent transcript, but no means of looking anything up. Send a subagent to find out something new, and keep `/btw` for what Claude already knows.

**Where does a fork fit?**
A fork starts from a copy of the current conversation, while an ordinary subagent starts from its prompt.